# Expected and unacceptable behavior compared: the Anthropic SDK for Rust

The Code of Conduct for the Anthropic SDK for Rust (GitHub repository anthropics/anthropic-sdk-rust) describes participant behavior in two lists of five items each. One says what participants should do, and the other says what is unacceptable.

**What the expected list asks for.** Participants use language that is welcoming and inclusive. They respect differing viewpoints and experiences, and they accept constructive criticism gracefully. Their focus is on what is best for the community and the project, and they show empathy toward other community members.

**What the unacceptable list rules out.** Harassment, intimidation and discrimination are unacceptable in any form. So are trolling, insulting or derogatory comments, and personal or political attacks. Harassment appears a second time, in an item that covers it whether it is public or private. Publishing other people's private information is unacceptable without explicit permission. A final item covers other conduct that could reasonably be considered inappropriate in a professional setting.

**Where the lists meet.** Constructive criticism is something participants are expected to accept gracefully, while insulting comments and personal attacks are prohibited. Differing viewpoints are to be respected, while political attacks are unacceptable.

Both lists follow the project's stated commitment to a welcoming and respectful environment for everyone who participates. The document makes that commitment regardless of race, ethnicity, nationality, religion, age, disability, body size, personal appearance, level of experience, gender identity and expression, or sexual identity and orientation.